The `tabular-review` skill in Anthropic's `corporate-legal` plugin instructs Claude to load context before reviewing documents. The first item is the practice profile at `~/.claude/plugins/config/claude-for-legal/corporate-legal/CLAUDE.md`, which supplies diligence structure, materiality thresholds and house format preferences. When the work concerns a specific deal, Claude also loads `~/.claude/plugins/config/claude-for-legal/corporate-legal/deals/[code]/deal-context.md`. If the user already has a schema file, `.review-schema.yaml`, that is loaded too.